**Once the server says a call is safe under `auto`, who executes it? We have built-in tools and one custom tool of our own in Claude Managed Agents.**

For the built-in tools, a call that the server determines to be safe executes as it would under `always_allow`, the policy that runs tools automatically. It does not reach your client for a decision, so it runs before any person has reviewed it, and its effects may not be reversible.

The custom tool differs because your application is what executes it. Its call does reach your client, as an `agent.custom_tool_use` event marked `allow`; you run the tool and return a `user.custom_tool_result` event. Where a person has to review a tool's calls first, give that tool `always_ask` instead of `auto`.